The deliverable of a building energy-audit service is a long written report, produced after `claude-opus-5` reads meter data through tools. When estimating a token allowance, the developer added up the investigation steps and treated the write-up as extra.

The write-up belongs in the estimate. A task budget (beta on the Claude API, header `task-budgets-2026-03-13`, set in `output_config.task_budget`) is an advisory token total for the full agentic loop, and final text draws it down just as thinking and tool calls do.

In Anthropic's worked example with a 100,000-token budget, the third request deducts 7,200 tokens: a 1,200-token grep tool result plus a 6,000-token findings report. Claude stops with `stop_reason: "end_turn"` and `remaining` near 81,000.

Leave room for the report in `total`. A budget that is clearly too small for the work can lead Claude to scope the task down, stop early with a partial result, or decline it.